Billing is one of the admin permission areas in Claude Enterprise custom roles. With "Can view," a member sees plan details, seat counts, invoices, billing addresses, and usage spend. With "Can manage," the member can also change seats, update payment methods, edit billing addresses, and configure spend limits and extra usage. The permission is set on the role's Permissions tab and affects only members whose role is set to "Custom."